Last quarter a product counsel waved through a type of feature that she now thinks deserves closer attention. If she tightens the rule, do the reviews she already delivered change too?

They do not. The examples in the `/product-legal:customize` skill of the claude-for-legal product-legal plugin say that moving a pattern from "fine" to "needs a real look" makes `/is-this-a-problem` and `/launch-review` start flagging it, while existing reviews stay as written; she must re-run them to apply the new posture.

Two other examples describe downstream effects. A new launch-review category makes `/launch-review` add a section for it, and `/is-this-a-problem` pattern-matches it in triage. A tighter marketing claims posture makes `/marketing-claims-review` flag more language as needing substantiation or reframing.